A documentary production company has a lead Claude agent that outlines episodes. Archive searching and fact-checking are done by other agents, and a producer currently copies text between them by hand. The developer wants the lead agent to hand out that work itself.

Claude Managed Agents configures delegation on the agent, through the optional `multiagent` object passed to `agents.create()`. Its shape is:

```
{
  type: "multiagent_20261001",
  subagents: {type: "enabled", predefined_agents: [...]},
  workflows: {type: "enabled"}
}
```

The `subagents` part sets the roster that this agent may delegate to, so the archive and fact-checking agents go into `predefined_agents` on the lead agent.

The `workflows` part controls dynamic workflows, and it has two details worth checking. Dynamic workflows are on unless disabled. Runs also call for an added line in the system prompt, which is the agent's `system` field.